`region` and `role_arn` are the two optional fields of the AWS `provider_config` in the Claude API endpoint `POST /v1/organizations/external_keys`, which creates an external key config. `region` is the AWS region; when omitted, it is derived from `kms_arn`, the KMS key's full ARN. `role_arn`, an IAM role ARN, is deprecated and ignored, so it should be left out. This config states the region explicitly and has no role:

```json
"provider_config": {
  "type": "aws",
  "kms_arn": "arn:aws:kms:us-east-1:111122223333:key/abcd1234-5678-90ab-cdef-000011112222",
  "region": "us-east-1"
}
```